A null pointer at the moment of muting audio is the risk when a Zoom Windows Meeting SDK app fetches a controller before joining, because controllers return `nullptr` outside a meeting. The Zoom plugin in the knowledge-work-plugins repository from Anthropic marks this sequence as wrong:

```cpp
// WRONG - cached before meeting joined
IMeetingAudioController* audioCtrl = meetingService->GetMeetingAudioController();
meetingService->Join(joinParam);
audioCtrl->MuteAudio(0, true);  // audioCtrl might be nullptr!
```

The fix is to call `Join` first and to postpone `GetMeetingAudioController()`, followed by a null check and then `MuteAudio`, until one callback has arrived. That callback is `MEETING_STATUS_INMEETING`.